One link serves two models when a team collects safety references for Claude Fable 5.1 and Claude Mythos 5.1. Suppose an organization calls `claude-fable-5-1` on the Claude API and has also been verified through one of Anthropic's verification programs, which Claude Mythos 5.1 requires. It needs only one document for both, because Anthropic wrote up the two models together. That document is their shared system card, found on anthropic.com at https://www.anthropic.com/claude-fable-5-1-mythos-5-1-system-card.